Priyanka has just become a Lead of a Model Context Protocol (MCP) working group. Her predecessor left a calendar reminder that says only "status report due", and she does not know when the reports fall due or where they belong.

The MCP project's rules for working groups settle both points. Each working group posts a quarterly update four times a year, at the end of January, April, July and October. The update is a document, and it goes in the group's own GitHub Discussions category. A message in the group's Discord channel is not the place for it, because that channel is meant for quick questions and coordination. Priyanka replaces the vague reminder with four dated ones and plans to publish each document in her working group's GitHub Discussions category.